**Decision guide: which read method in the Anthropic Go SDK's beta organization services?**

All methods below belong to anthropic-sdk-go, start with `client.Beta.Organization.`, are beta, send a GET request, and return an `error` beside the result. A `Get` method takes a context and an ID string, and a `List` method takes a context and a params value. RBAC means role-based access control.

- **You want the user cost report.** Use `Analytics.UserCostReport.List` (/v1/organizations/analytics/user_cost_report). It takes `anthropic.BetaOrganizationAnalyticsUserCostReportListParams` and returns `*pagination.ReportPageCursor[anthropic.BetaAnalyticsCostUsersItem]`. It is the only list in this guide that uses `ReportPageCursor`; the others use `*pagination.PageCursor`.
- **You want spend limit records.** `SpendLimits.Get` (/v1/organizations/spend_limits/{spend_limit_id}) returns one `*anthropic.BetaSpendLimit`, and `SpendLimits.List` (/v1/organizations/spend_limits) returns a page of that type.
- **You want effective spend limits.** Choose `SpendLimits.Effective.List` (/v1/organizations/spend_limits/effective). Its page contains `anthropic.BetaSpendSummary` items, not `BetaSpendLimit` items.
- **You want requests to raise a limit.** `SpendLimits.IncreaseRequests.List` reads /v1/organizations/spend_limit_increase_requests, and `SpendLimits.IncreaseRequests.Get` reads that path plus /{spend_limit_increase_request_id}. Both work with `anthropic.BetaSpendLimitIncreaseRequest`.
- **You want RBAC groups.** `RBACGroups.List` reads /v1/organizations/rbac_groups with `anthropic.BetaOrganizationRBACGroupListParams`, and `RBACGroups.Get` reads /v1/organizations/rbac_groups/{rbac_group_id}. The item type is `anthropic.BetaRBACGroup`.
- **You want RBAC roles.** `RBACRoles.List` reads /v1/organizations/rbac_roles, and `RBACRoles.Get` reads /v1/organizations/rbac_roles/{rbac_role_id}. The item type is `anthropic.BetaRBACRole`. This service has no create, update or delete method, whereas `RBACGroups` has all three.